Developers who work in Claude Code or Claude.ai can run collections to test APIs, generate idiomatic client code, and keep their Postman workspaces synchronized with their codebase while staying in the environment they prefer. Anthropic's case study credits this to integrations that carry Postman's API context into agentic workflows. Postman released them in three forms: a Claude Code plugin, a Claude connector, and a Claude skill.